Spellcheck in Claude Desktop on Linux involves downloading a dictionary, and v2.19675.0 (2026-10-01) listed that download under Egress Requirements for third-party (3P) deployments. An administrator who does not want the app to fetch the dictionary should expect spellcheck to be turned off as well. Both effects come from `disableNonessentialServices`, which that release extended on Linux to skip the download and disable spellcheck.